**Troubleshooting a tau2-bench sweep from the Picking the Right Model workshop**

The problems below can come up when running Sierra's `tau2-bench` under the eval-audit-and-sweep skill in anthropics/cwc-workshops. Each fix follows the skill's tau2-bench reference.

**The 1-task smoke test does not pass yet.** The reference expects a working install before anything else. Use the workshop's `TAU_BENCH_SETUP.md`, or do it briefly: `git clone https://github.com/sierra-research/tau2-bench`, `cd tau2-bench`, and `pip install -e .` inside a fresh venv on Python 3.12 or later, followed by adding `ANTHROPIC_API_KEY` to `.env`.

**Every `tau2 run` crashes in `voice.utils.audio_preprocessing`.** This happens on Python 3.13 when a package is missing. Run `pip install audioop-lts`.

**The plotter cannot find its library.** tau2's dependencies do not include it, so run `pip install matplotlib`.

**There is no flag for thinking or effort.** That is expected, since tau2's CLI exposes only `--agent-llm` for the agent. The skill patches `src/tau2/agent/llm_agent.py`, where `_generate_next_message` makes the agent's completion call. It adds a helper, `_sweep_extra_kwargs()`, that reads the settings from environment variables, and each `generate(...)` call receives them like this:

```python
**{**self.llm_args, **_sweep_extra_kwargs()}
```

Check that `LLMAgent`, `LLMGTAgent` and `LLMSoloAgent` were all changed; a `replace_all` on `**self.llm_args,\n        )` handles them together. The user-simulator and judge code is in separate modules and stays as it was.

**Pyright reports around 15 diagnostics after the edit.** They existed before the patch, have nothing to do with it, and can be ignored.

**Results land in a doubly nested folder.** `--save-to` received a path. tau2 always writes to `data/simulations/<name>/results.json`, so pass a slug such as `sonnet_ton_ehigh_tr0`. Encoding model, thinking, effort and trial in the slug lets reruns skip completed cells.